**Every clock in Claude's code execution tool, shortest first**

Several time-related rules govern the Claude API's code execution tool and its container, the sandbox where Claude's code runs. Each has a different trigger and consequence.

**90 seconds: a REPL cell.** With programmatic tool calling, where tools are called from within the sandbox, each REPL cell has a 90-second wall-clock limit. The same setup brings a benefit: with `code_execution_20260120` or later and programmatic tool calling, a reused container keeps its Python interpreter state as well as its files. On Claude Haiku 4.5, neither programmatic tool calling nor REPL state persistence is available.

**About 5 minutes: inactivity.** An idle container is checkpointed. A request that carries its ID within the 30-day window restores it.

**30 days: lifetime.** The count starts at creation. Past it, the container has expired and cannot be reused.

Three more rules come without a number to plan around.

**Maximum execution time.** A tool call that runs beyond it returns the error code `execution_time_exceeded`. This covers Bash calls and text editor calls alike, with or without programmatic tool calling.

**`expires_at`.** This timestamp in the response's `container` object rolls forward and is shorter than the 30-day limit, which it does not report. An application that needs the final date can record when the container was first created.

**A long-running turn.** The API may pause it and return the stop reason `pause_turn`. Passing the response back as-is in another request lets Claude carry on. That request needs the response's container ID in its `container` parameter; otherwise it runs in a new container and the turn's earlier files are lost.